**What happens when shared session storage fails for a Claude Agent SDK agent**

Suppose a hosted Claude Agent SDK agent copies its conversation transcripts to Postgres, S3 or Redis and one copy fails. The agent is not interrupted, and the failure is reported as `mirror_error`. This follows from the write order: the transcript reaches the local disk before any copy is made, in every case. Local storage remains part of the setup even with shared storage configured, because the adapter doing the copying, `SessionStore`, only mirrors what was written locally.